Deep Purple and Cosmic Blue are the first two colors in the palette of Midnight Galaxy, a theme from the theme-factory skill in Anthropic's anthropics/skills repository. Deep Purple has the hex code `#2b1e3e` and serves as the theme's "Rich dark base". Cosmic Blue has the hex code `#4a4e8f`, and its stated role is "Mystical mid-tone".